**Showing the attorney that the prior-work check happened**

A reviewing attorney needs to know that the search for earlier triage or privacy impact assessment (PIA) work was actually carried out, even when it returned nothing. So for a new counterparty or activity, the Data Processing Agreement review reports the empty result in plain words, for example "No prior triage or PIA on this counterparty in outputs folder". Claude is given this instruction by `dpa-review`, a skill in the privacy-legal plugin published in Anthropic's anthropics/claude-for-legal repository.